Last week the Claude Code CLI refused to connect Grace, a data engineer, to her company's organization and showed an email mismatch error during authentication. Her admin has since corrected the Google Workspace settings, so SCIM provisioning and SAML single sign-on send Claude the same address, and has completed the full sync.

Grace now re-runs the SSO login for Claude Code. Her company is on an Enterprise plan, so she uses:

```
claude auth login --sso
```

A colleague in a Console organization would run this version:

```
claude auth login --console --sso
```

In either case the person confirms that the email matches their provisioned seat. This step is part of verifying the fix whenever Claude Code was affected by the mismatch, which occurs on Enterprise plans and in Console organizations that use SCIM provisioning.